**`POST /v1/memory_stores/{memory_store_id}/memories`**

This endpoint creates a memory in a Claude Managed Agents memory store. Memory stores, which are in beta, let an agent keep information from one session to the next. The request supplies a `path` that says where the memory lives in the store and the `content` to save there. In the Python SDK the method is `client.beta.memory_stores.memories.create()`, with the store ID as its first argument.

```python
# store is an existing memory store
mem = client.beta.memory_stores.memories.create(
    store.id,
    path="/preferences/formatting.md",
    content="Always use tabs, not spaces.",
)
```